**Q: I'm adding a cache to my MCP client. When does the clock start on a cached result, and how do I decide it's too old?**

Start the clock when the response arrives. Under the Model Context Protocol proposal SEP-2549 (created 2026-04-09, status Final), the client records its local time of receipt as `t_received` and SHOULD consider the response fresh while this holds:

```
now < t_received + ttlMs
```

Here `ttlMs` is the server's time-to-live hint, counted in milliseconds. Once the condition is false, the response is stale, and the client SHOULD re-fetch on next access, meaning the next time it needs the data. A relevant change notification invalidates the cached copy earlier. SEP-2549 preserves the accepted design, while the current MCP specification holds the authoritative requirements.